"Groceries and more delivered as fast as 30 minutes" is the tagline attached to one of the plugins that can be added to Claude. The claim about speed comes from the plugin's own listing, which gives 30 minutes as the quickest delivery. The plugin described this way is Instacart, and it appears among the plugins in the Claude marketplace with an "Add to Claude" link.